When your own Python code should consume the HTTP body of a Claude API response piece by piece, the call belongs in a `with` statement. That context manager is mandatory, because it is what ensures the response gets closed. The Anthropic Python SDK offers this pattern through the `.with_streaming_response` property, placed between the resource and the method name.

```python
from anthropic import Anthropic

client = Anthropic()

with client.messages.with_streaming_response.create(
    model="claude-opus-5-6",
    max_tokens=1024,
    messages=[{"role": "user", "content": "Hello"}],
) as response:
    for line in response.iter_lines():
        print(line)
```